A logistics company runs its dispatcher assistant on Claude Models on Google Cloud (Anthropic managed). Shift-long chats keep growing, and the team wants to condense them at each handover, at a moment the application picks.

On-demand compaction fits: a request with `"compaction": {"type": "summarize"}` and the `compact-2026-09-04` beta header returns a signed summary block that replaces the earlier messages. On the Anthropic-managed Google Cloud offering, it is in beta through the Messages API for these 17 models:

- Claude Fable 5.2, Fable 5.1, Fable 5
- Claude Mythos 5.2, Mythos 5.1, Mythos 5
- Claude Opus 5.6, Opus 5.5, Opus 5, Opus 4.8, Opus 4.7, Opus 4.6
- Claude Sonnet 5.6, Sonnet 5.5, Sonnet 5, Sonnet 4.6
- Claude Haiku 5.5

The dispatcher assistant uses Claude Sonnet 4.6, which is listed, so the team can add handover summaries without changing models.